HIPAA eligibility is one of the data handling statuses stated for a Claude Platform feature, next to zero data retention. For the feature that stores uploads, assigns each a `file_id` and lets developers download files created by skills or the code execution tool, the HIPAA entry reads Not eligible. That feature is the Files API, which uses the `/v1/files` endpoint.